Prompt injection and jailbreaks can affect Claude's computer use tool, as they can any frontier AI system. With desktop control, one route is instructions embedded in webpages or images, so security precautions must be applied. Always review and verify Claude's computer use actions and logs carefully. Tasks that require perfect precision, or that involve sensitive user information, should not be given to Claude without human oversight.